The Claude Console at https://platform.claude.com is where members of an organization with existing access to self-hosted Claude Managed Agents sign in. After signing in, switch to the organization that holds the access. Where no such organization exists for you yet, access has to be requested, and the way to ask for it is to contact your Anthropic account team.